Saving an approved announcement as a Slack draft takes two tool calls in sequence. Finding the target channel's ID comes first, using `slack_search_channels`. Creating the draft in Slack follows, using `slack_send_message_draft`. Neither call is made until the user has approved the text. The sequence is the fourth step that `draft-announcement`, a command in the partner-built Slack plugin, gives to Claude.